The archivist at a historical society describes scanned wartime letters with a shell script that calls the `ant` CLI. Some letters get declined, and she reruns those by hand against another model. She would like the rerun to be automatic.

Claude Platform's client-side refusal fallback middleware (beta) does this job: when a response has `stop_reason: "refusal"`, it retries the request on the entries of a fallback list. It isn't part of the `ant` CLI, though, and the Rust SDK lacks it too. To use it, she has to move the script to one of the seven SDKs that ship it: Python, TypeScript, C#, Go, Java, PHP or Ruby. If she picks Python, the class to register on the client is `BetaRefusalFallbackMiddleware`, and the Create a Message calls must go through the beta namespace.